**Comparison: asking questions and creating work in Linear**

Linear is a product development system with a listing in the Claude Marketplace. That listing says that with Claude in Linear Agent, teams can build using context from their issues, projects, documents, and connected tools. Two of the capabilities it names run in opposite directions: one takes information out of the team's workspace, and the other puts new work into it.

**Getting information out.** Under the heading "Find answers quickly," the listing says that users can ask questions about ongoing work. The answers, it says, are grounded in the team's workspace. The user begins with a question and ends with an answer.

**Putting work in.** Under the heading "Turn conversations into work," the listing names three actions: creating issues, organizing projects, and updating plans. It adds that these can be done without switching away from the discussion. The team begins with a conversation and ends with new or changed items to work from.

**How they differ.** The first capability is described in terms of questions and answers, and its stated qualifier concerns where the answer comes from, which is the team's workspace. The second is described in terms of actions, and its stated qualifier concerns where the team stays while acting, which is the discussion itself.

**Where they overlap.** Issues and projects appear on both sides of the listing's account. They are among the things a team can create and organize from a conversation, and they are also two of the four kinds of context, alongside documents and connected tools, that teams can build with through Claude in Linear Agent.